Two habits can break a self-built bucket for Enterprise Frontier Safeguards (beta) customer-owned storage on Amazon S3. One is referring to the KMS key in default encryption by alias name, alias ARN, or bare key ID, when only the key ARN is accepted. The other is customizing lifecycle rules: the bucket gets the CloudFormation template's rules and no others, and dropping a required one or adding one that expires objects causes a failure. Both problems surface in the Claude Console's **Connect storage** dialog as a failed **Test setup**.